**Four groups of authentication tests**

Registration, login, JWT tokens and password reset each get their own group of tests in the authentication example from Anthropic's guide "Scaling agentic coding across your organization". The groups are marked by comments, in this order:

```python
# Registration Tests
# Login Tests
# JWT Token Tests
# Password Reset Tests
```

The guide presents them as what Claude Code returned when asked for comprehensive authentication tests: one Python pytest file named `tests/test_auth_system.py`.